To survive busy periods, a weather-alert service falls back from one Claude model to another, reusing the same Messages API request and changing only the `model` string. That request includes `thinking: {"type": "disabled"}`, and the developer assumes that anything valid for the first model is valid for the second.

The assumption holds for the feature but not for the value. Every Claude model supports thinking, the step in which Claude works through a problem before answering. However, each model has its own default and its own list of accepted `thinking` values. The value `"disabled"` turns thinking off only on models that accept it, and just a few models allow that. The fallback code should store a `thinking` setting alongside each model name, checked against what that model accepts. If the aim is cheaper, quicker alerts, lowering effort is the better first step.